The maintainer of a cooking school's course portal has started a branch that renames every request type to its beta twin. He assumes that slide generation and keeping Claude's files between requests both demand it. The branch can be deleted.

In the Anthropic Go SDK, the `Container` field of a Messages API request is a union with two variants, and both are non-beta. `OfContainers` loads Agent Skills, such as the `pptx` presentation skill. `OfString` passes back a container id when no skills are in use. Either one is set on `anthropic.MessageNewParams` and sent with `client.Messages.New`, so `client.Beta.Messages.New` is not needed for them.

```go
// With skills
withSkills := anthropic.MessageCreateParamsContainerUnion{
    OfContainers: &anthropic.ContainerParams{Skills: skills},
}
// Reusing a container, no skills
reuse := anthropic.MessageCreateParamsContainerUnion{OfString: anthropic.String(id)}
```

Skills also need a code execution tool; `CodeExecutionTool20260521Param` is non-beta as well.